No single discount describes what cached input tokens cost across Claude models. A multiplier of 0.025× base input price applies to Claude Fable 5.2 and Claude Fable 5.1 along with their counterparts, Claude Mythos 5.2 and Claude Mythos 5.1. Twice that, 0.05×, is the rate for Claude Opus 5.6, Claude Opus 5.5, Claude Sonnet 5.6 and Claude Sonnet 5.5. Remaining models bill 0.1×. These multipliers are the per-model cache read prices in Claude prompt caching.